**Quantity signs in Infor M3**

Infor M3 writes order, delivery and receipt quantities as positive numbers, according to the ERP connector file in the Claude for Manufacturing plugin. Only its material plan signs demand negative. Oracle NetSuite, the plugin's other ERP, differs: it writes sales order and fulfilment lines negative. The plugin's skills record the M3 sign rule for each record type in the *Integrity checks* part of `join-keys.md`.